A product owner at a meal-kit service asks an engineer to edit the routing settings on the customer side of the support center. The engineer has only found the agent-side path so far.

The Zoom Contact Center API calls these consumer routing profiles and gives them their own path, separate from `/contact_center/agent_routing_profiles`. The Contact Center reference in the Zoom plugin for Claude (anthropics/knowledge-work-plugins) shows that they are listed with GET and created with POST at `/contact_center/consumer_routing_profiles`. A single profile is read with GET, updated with PATCH or deleted with DELETE at `/contact_center/consumer_routing_profiles/{consumerRoutingProfileId}`.

To edit an existing profile, the engineer lists them and then patches one:

```
GET   https://api.zoom.us/v2/contact_center/consumer_routing_profiles
PATCH https://api.zoom.us/v2/contact_center/consumer_routing_profiles/{consumerRoutingProfileId}
```

The operation IDs for these two calls are `Listconsumerroutingprofiles` and `Updateaconsumerroutingprofile'sdetails`.